A volunteer running a community radio show drafts segment notes with Claude Haiku 4.5. He wants to mention a local election held in November 2025 and is unsure whether the model could know the outcome.

Claude Haiku 4.5 was trained on data up until July 2025. That month is its knowledge cutoff, the end of the data the model learned from, and the November election happened afterward. Claude Haiku 4.5 may therefore be unaware of the result, and it may not have accurate information if he asks. He should get the outcome from a current news report. It also helps to keep the two Haiku versions apart: Claude Haiku 5.5 was trained on data up until June 2026, almost a year beyond the July 2025 cutoff of Claude Haiku 4.5.